The `egress.gateway` block in `cma-values.yaml` is added in the final step of installing the egress gateway (`cma-egress`) for self-hosted Claude Managed Agents on Kubernetes, the step that moves sandboxes onto it. Change `egress.mode` to `gateway` in the same edit. The block takes the two Service names printed by `kubectl -n cma-server get svc`; a new install calls them `cma-server` and `cma-server-egress`.

```yaml
egress:
  mode: gateway
  gateway:
    serviceIP: 34.118.224.53   # the address that you chose
    serverService: cma-server
    serverEgressService: cma-server-egress
    apiServerCIDRs:
      - 203.0.113.10/32        # the cluster's API endpoint
```